**OK, the probe says a conversation broke. How do I get from that to the code that edited the history?**

Start from `first_break_turn` in the `drop_block_probe.py` summary and compare it against your harness code. Preserved thinking on the Claude API (Opus 5.5+, Claude Mythos 5.1 and others) binds each `thinking` block to three parts of the request, so log a client-side digest of all three per request: a hash of the canonical `system`, of the name-keyed `tools`, and of `messages` up to each replayed thinking block. The request in which that digest changed is the request after the edit. Inspect whatever ran just before it, such as truncation, a re-rendered system prompt or a tool list that grew.